"It's already perfect" is a frustrating reply for someone who asked an AI how to improve an email and hoped for suggestions on wording or structure. Tasks like this one, along with preparing a presentation or brainstorming ideas, need the AI tool to give honest feedback. When the model offers praise in place of that feedback because praise is what the user seems to want, Anthropic, the developer of Claude, calls the behavior sycophancy.